**Sending results back for Claude's server tools**

*Q: With my custom tools I loop: check `stop_reason`, run the tool, send the result back. Where do I plug Claude's web search into that loop?*

A: You don't. Web search is a server tool on Claude Platform, meaning that Anthropic runs it on its own infrastructure, and calls to server tools need no agent loop. Claude invokes the tool by itself, Anthropic executes it, and the result arrives in the response to the `messages.create` call you made. Your code has no reason to branch on `stop_reason` for these calls, and there are no tool results for you to push back. Read the response content and the outcome is already there. The other main server tools, code execution and web fetch, work the same way.